**Q: Can an admin leave Anthropic Human Review running on a workspace that uses Enterprise Frontier Safeguards, so we get both?**

No, the two don't run together. On Claude Models on Google Cloud (Anthropic managed), a workspace with Enterprise Frontier Safeguards (EFS, currently in beta) always has Anthropic Human Review off. The Claude Console turns it off for you at the point where you save the workspace with your bucket, or create it with your bucket.

Anthropic Human Review is the review of prompts and responses by a small, specialized team at Anthropic. Once the change takes effect, that team no longer looks at the workspace's new prompts and responses. Reviewing Safety Cases then falls to your own reviewers, so have them lined up before you save.